A new hire on the support desk has been handed a Grafana address and a token. Before doing anything else, he wants to confirm that the instance is up and learn whose identity the token carries.

The grafana-api skill reference in Anthropic's claude-tag-plugins repository lists four Grafana HTTP API endpoints for this. `GET /api/health` requires no auth, so he can call it without the token. It returns:

```json
{"database":"ok","version":"..."}
```

With the token sent as `Authorization: Bearer ${GRAFANA_TOKEN}`, `GET /api/user` returns the current authenticated user or service account, and `GET /api/org` returns the current org for that token. `GET /api/frontend/settings` returns the instance config, which includes the default datasource and feature toggles. Because the health call needs no token, it checks the instance separately from his credentials.